**Monitoring Cowork activity**

Monitoring is the organization control that exports members' Cowork activity to your organization's OpenTelemetry collector. In a Claude Team or Enterprise organization it is controlled separately from plugin availability, the setting in **Organization settings** that decides which plugins members can use in claude.ai and Cowork.